**If our key protects the CA certificate we upload to an MCP tunnel, does it cover that certificate's fingerprint as well?**

No, the two are under different keys. In Claude Enterprise with customer-managed encryption keys, your organization's key encrypts two kinds of MCP tunnel data: tunnel names and certificate authority (CA) certificates. The condition is timing, since your key applies to the ones that you add while it is active.

Certificate fingerprints are encrypted with Anthropic's key. The same goes for the names of your tokens and for connector URLs. A CA certificate added under an active customer-managed key is therefore encrypted with your key, while its fingerprint is encrypted with Anthropic's.

MCP requests and responses are a separate case and follow the key coverage of the Claude product that sends them.